Months after her nonprofit changed email domains, Beatriz adds a new program officer to the group that may use Claude through Google sign-in. The new hire can't get in. During the domain change, the nonprofit had set Google to send Claude each person's address from an extra directory field, and that field is empty for him.

That field is the custom user attribute used for an email domain change under Claude's Google Workspace single sign-on, a method that works only without Google directory sync (SCIM). It must be filled in for everyone assigned to the Claude app, including each new user assigned later, and anyone left blank may not be able to sign in. For a person with a Claude account, the value is the email address on that account. For someone with no account yet, like this hire, Beatriz enters his own address. Google Workspace support helps with custom attributes.